**Can I keep web fetch in Chat but stop Claude from running commands in the sandbox? Claude Desktop on 3P.**

Add `"Bash"` to `disabledBuiltinTools`. In Chat in Claude Desktop on third-party (3P), web fetch keeps working, while commands in the advanced file analysis sandbox, the local VM where Claude runs code against attachments, are turned off. The option matters because web fetch and sandbox commands share the `allowedEgressHosts` list, so a host listed for fetching is also open to commands unless its entry opens it to web fetch alone.

The entry reaches beyond Chat. With it, Claude also can't run commands with its shell tool in tasks or Code sessions, including the tasks that users start from the home screen.